**Lance Martin's article and the claude-api skill**

Readers who want to use all the tools and patterns from Lance Martin's article on building agent harnesses are directed to Anthropic's claude-api skill. Martin wrote the piece as a member of technical staff on the Claude Platform team, and it carries the date April 2, 2026. The full title is "Agent Harness Design: 3 Patterns for Harnessing Claude's Intelligence."